**Enabling reviews without also enabling PR Steward**

An admin who wants Claude Code's Code Review on newly added GitHub repositories, but not PR Steward, checks two boxes before confirming. **Code review** stays selected. **Steward** gets cleared if it is selected and the admin is able to change it; a team that wants PR Steward on the same repositories keeps it. Clicking **Turn on** then completes setup. These controls are in the claude.ai dialog titled **Choose what Claude does on these repositories**.